**New key, old cursor: what should the request look like?**

*We rotated our Compliance Access Key this morning. I believed that resets pagination, so do I have to re-read the whole Activity Feed?*

No re-read is needed, since Claude Compliance API Activity Feed cursors survive key rotation. Put the new key in the header and reuse the `first_id` that you saved from an earlier response as `before_id`:

```bash
curl --fail-with-body -sS -G \
  "https://api.anthropic.com/v1/compliance/activities" \
  -H "x-api-key: $ANTHROPIC_COMPLIANCE_ACCESS_KEY" \
  -H "anthropic-version: 2026-10-21" \
  --data-urlencode "limit=5000" \
  --data-urlencode "before_id=activity_01DeFgHjKmNpQrStUvWxYzAb"
```

This GET returns activities newer than the cursor. The key needs the `read:compliance_activities` scope. Continue paging until `has_more` is `false`.